Can your system give a claude.ai project a code that isn't on the category's list? In the Claude Enterprise project tags beta, that turns on the tag key. Where claude.ai shows **Any value**, every valid value is accepted except archived ones. Where it shows **Predefined values only**, the code has to be on the key's list. The Admin API reports this in the `allow_any_value` field: `true` for the first case, `false` for the second.